**Three boundaries of a code execution container**

A code execution container, where the Claude API code execution tool runs Claude's commands, has three boundaries. Sandbox isolation separates it fully from the host system and from other containers. File access is limited to the workspace directory only. Workspace scoping ties the container to the workspace of the request, in the same way that the Files API is scoped.